**Q: When the model calls a tool during MCP sampling, how does my answer get tied to the right call?**

The link is the call's identifier. In Model Context Protocol (MCP) Sampling, a tool use block has `id`, `name` and `input`:

```json
{
  "type": "tool_use",
  "id": "call_abc123",
  "name": "get_weather",
  "input": { "city": "Paris" }
}
```

The tool result block repeats that `id` value in `toolUseId` and returns the output in a `content` array:

```json
{
  "type": "tool_result",
  "toolUseId": "call_abc123",
  "content": [
    { "type": "text", "text": "Weather in Paris: 18°C, partly cloudy" }
  ]
}
```

Every tool use needs a matching result, sent in a user message that holds only tool results. Sampling, the feature through which servers request completions via the client, is deprecated as of protocol version `2026-07-28`; new implementations SHOULD NOT adopt it.